A bookkeeper at an accounting practice does most of her work in the Cowork desktop app, and her manager wants to know which line of the Claude Team plan report holds it. The manager assumes the newly added line contains only browser conversations.

That line is broader. Chat and Cowork unified reports the new unified Claude experience, which merges chat and Cowork, and for a member with access to the experience it covers three kinds of activity: the member's chats, their cloud sessions, and their use of the Cowork desktop app. Cloud sessions are the longer tasks that Claude runs in an Anthropic-managed cloud environment. As long as the bookkeeper has access to the unified experience when she works, her desktop app usage lands under Chat and Cowork unified, so that's where the manager should look rather than under Cowork.